**Before I add Ketryx to Claude, I'd like to know what it actually exposes. How many tools does it come with, and what are they called?**

The Ketryx listing in the Claude marketplace names nine tools. They are find_projects, find_versions, get_kql_filter_context, list_configuration_items, resolve_references, get_item_records, get_items_change_history, hybrid_search_items and get_project_settings. Four of the names begin with "get", two begin with "find", and the remaining three are list_configuration_items, resolve_references and hybrid_search_items. The listing describes Ketryx as a way to "Search and explore regulated software lifecycle data," and it says that Ketryx MCP gives AI tools direct access to a user's unified compliance data.